Years of seasonal microsites will leave a tour-bus operator's trip planner with many alert addresses at Anthropic, if the developer follows his plan: register one per season and switch it off afterward.

The plan has a ceiling. An organization can have up to 32 organization webhook endpoints, a beta feature on the Claude API (header `webhooks-2026-10-07`). Endpoints whose `state` is `disabled` still count toward the 32, so 30 disabled ones leave room for just two more. Endpoints that are no longer wanted can be deleted through the Admin API under `/v1/organizations/webhooks`, with an Admin API key, for example.

The rule about addresses treats `state` differently. It is stated for enabled endpoints: two enabled organization webhook endpoints in one organization can't share a `url`. To receive several event types at one address, list them all in a single endpoint's `enabled_events`.